Contract terms are one place to check whether legacy zero data retention (Legacy ZDR) is in place for an organization that uses the Claude API. A different question comes up after using a feature outside ZDR, such as the code execution tool: what options exist for deleting the data it holds? For that discussion, and as the second way to confirm Legacy ZDR status, get in touch with the Anthropic account representative.